**`/mnt/session/outputs/` in Claude Managed Agents**

`/mnt/session/outputs/` is the directory where artifacts land in a Claude Managed Agents session. Artifacts are the files that an agent produces during a run, and a session is one such run. Client code lists them with `files.list`, passing the session's ID as `scope_id`:

```
files.list({scope_id: session.id, ...})
```

The `...` stands for any remaining arguments to the call.